The Claude Code extensions for VS Code and JetBrains and local MCP servers are examples of features rated both Available and Not covered in a Claude Enterprise organization with the HIPAA configuration applied. Members can use them without any action from an Owner, but the organization's Business Associate Agreement (BAA) with Anthropic doesn't cover them. Owners should tell members to keep protected health information (PHI) out of these and out of every other Claude Code or Cowork feature with that pair of ratings.